Ines runs a long codebase analysis from a Python script and walks away from her desk. She would like the agent's status alerts to reach her team chat rather than going unseen.

`Notification` hooks in the Claude Agent SDK receive system notifications from the agent so they can be forwarded to external services such as Slack. No matcher, the optional filter pattern, is needed. The callback returns an empty object because `Notification` hooks don't modify agent behavior:

```python
async def notification_handler(input_data, tool_use_id, context):
    try:
        await asyncio.to_thread(_send_slack_notification, input_data.get("message", ""))
    except Exception as e:
        print(f"Failed to send notification: {e}")
    return {}

options = ClaudeAgentOptions(
    hooks={
        "Notification": [HookMatcher(hooks=[notification_handler])],
    },
)
```

`_send_slack_notification` is her own synchronous helper that POSTs the text to a Slack incoming webhook.